**From cause to error label in an Inference hooks connection test**

Entering `localhost`, an IPv6 address or a private IP as the AI security server's host in Claude Enterprise Inference hooks yields "Private or internal IP". A hostname that resolves to a private address gets a different label, "Transport error", which also covers failed DNS lookups, TLS handshakes and connections. A URL failing the structural check, which calls for `https://` on port 443, is "URL rejected". An organization lacking a signing secret would send the test unsigned and sees "Signing secret required"; **Generate secret** under **Request signing** fixes it.